`omitClaudeMd` is an optional boolean on `AgentDefinition`, the TypeScript Agent SDK type for programmatically defined subagents, and requires v0.3.271 or later. It leaves the user, project and local CLAUDE.md files out of the agent's initial context. Use it for agents that take everything they need from the Agent tool prompt. Two limits apply: managed policy files still load, and the field is ignored when the agent runs as the main thread agent.

```typescript
const agent: AgentDefinition = {
  description: "Use for self-contained text edits",
  prompt: "You edit the text you are given.",
  omitClaudeMd: true
};
```